`ANTHROPIC_ENVIRONMENT_ID`, `ANTHROPIC_ENVIRONMENT_KEY`, and `ANTHROPIC_WEBHOOK_SIGNING_KEY` all belong on the host that runs a webhook handler for a self-hosted Claude Managed Agents worker (beta). The first holds the environment ID and the second holds the environment key. The third holds the webhook signing key, which the handler uses to verify incoming payloads. Export the signing key alongside the other two:

```bash
export ANTHROPIC_WEBHOOK_SIGNING_KEY="whsec_..."
```